**Questions and answers about the Claude Tag Create Bundle request**

A Bundle is a named set of access that Claude can use in a Slack channel or workspace. These answers concern `POST /v1/organizations/claude_tag/bundles`, which creates one.

*Does the request need a special header?*
Yes. The endpoint is in beta, and each request must include `anthropic-beta: experimental-claude-tag-2026-10-21`.

*My request timed out. Can I send it again right away?*
No. Wait briefly and list the Bundles first, and do the same after a 5xx error. Names are not unique, so the API treats a repeated request as a new Bundle and you could end up with two that share a `display_name`.

*What is the difference between `description` and `instructions`?*
Both are optional strings that accept null. `description` records what the Bundle is for and holds up to 2,000 bytes of UTF-8. `instructions` is text for Claude, up to 10,000 bytes of UTF-8, and it is added to the instructions of every session that can use the Bundle. Guidance meant for Claude therefore goes in `instructions`.

*Why did the spaces around my description disappear?*
The API removes leading and trailing white space from `description`. A blank value, like null, results in a Bundle with no description.

*How do I create a Bundle without instructions?*
Leave the parameter out, or send null or an empty string. The returned `BetaClaudeTagBundle` object shows `instructions` as null when the Bundle has none.